Because web pages can influence the model's next steps, a browser it controls should use a disposable profile and sit in a sandbox with egress controls; a person's everyday browser is the wrong target. Guidance for going further is in "Running a browser toolset safely", part of `browser-toolset.md` in both the Python and TypeScript Anthropic SDK repositories, and it should be read before aiming the tool elsewhere. This warning comes from the README of the Browser Toolset Quickstart in anthropics/claude-quickstarts.